A technical lead at a small agency is reviewing advice that a colleague pulled from a Claude plugin about a Zoom transcription project. Before trusting it, she wants to know what that advice was checked against.

The Zoom plugin, a partner-built Claude plugin in the anthropics/knowledge-work-plugins repository, answers this in its Scribe skill. The skill includes a reference called "Samples Validation", which lists the materials it was validated against:

- the official quickstart repository, https://github.com/zoom/scribe-quickstart/
- the official docs pages under `docs/ai-services/`
- the AI Services OpenAPI inventory at `api-hub/ai-services/methods/endpoints.json`
- two Zoom blog posts, used as context: `introducing-zoom-ai-services` and `voice-insights-modernize-customer-support-with-scribe`

She can open the reference at `partner-built/zoom-plugin/skills/scribe/references/samples-validation.md` and compare her colleague's notes with those four kinds of material.